**We bill everything against client-matter numbers at my firm, and I'd love to label our Claude work the same way. Is there some way to stick our own numbers on it?**

Project tags does this, provided your firm is an eligible Claude Enterprise organization. The feature lets people tag three kinds of things: projects, chats, and sessions. The tag carries a code that your organization already uses, and Anthropic's changelog gives a charge code and a client-matter number as its examples, so your case matches one of them directly. Once the work is tagged, most of its spend can be viewed by tag. Tagging chats and sessions that sit outside projects is something an Owner in your organization can allow.